Custom data retention is a setting in Organization settings that governs conversations, projects and artifacts, with a minimum of 30 days. In the new unified Claude experience on Enterprise plans (Chat and Cowork unified), conversations are kept until the member deletes them, or according to this setting if the organization has set one. The period is measured from the most recent activity in the conversation or in any cloud session that Claude started from it.